An engineering consultancy on Claude Enterprise has a housekeeping job that deletes finished chats first and afterward looks for documents Claude produced in them. The second step always comes back with nothing to work on.

The order is backward. Once a chat is deleted, no Compliance API endpoint lists its remaining files by chat, and Get chat messages stops returning their IDs.

The job should call Get chat messages while the chat still exists, using a Compliance Access Key with `read:compliance_user_data`, and save every `claude_file_` ID found in two places:

- `generated_files`
- `files` on assistant messages

With those IDs stored, the job can delete the chat and pass each ID to Delete file. One limit remains even in the right order: Get chat messages might not list every file that ends up remaining, so the saved list cannot be treated as guaranteed complete.